**Golden answers**

A golden answer is the ideal output paired with a test input, used when that pair goes into a Claude prompt as a multishot example. The Claude Cookbook recipe "Generate synthetic test data for your prompt template" (August 2024) gives two ways to obtain one for a synthetic test case, a set of variable values that Claude has invented. The developer can write the answer from scratch, or have Claude write an answer and then edit it to taste.